An automation engineer is leaving a media company on Friday, and her manager, Owen, wonders whether the company-wide scripts she set up for Claude will stop working when her access is removed.

With centralized management, in beta on Enterprise plans, parent-level API keys belong to the parent organization (the company), and they stay active after the person who created them is removed from it. Owen, a parent admin, can find her keys on the API keys page of the console at admin.claude.com, which shows each parent-level key's scopes, organization, creator, and creation date. If he wants one of them to stop, he disables or deletes it from its actions menu.

Keys scoped to a single child organization don't appear on that page. They stay in that organization's admin settings.